**Getting `.env` into new Claude Code worktrees**

If the new git worktrees that Claude Code creates need a copy of a file that git ignores, `.env` being a typical case, the answer is a file in the repository and not an entry in settings.json. Skip the `worktree` setting for this purpose. Create a file named `.worktreeinclude` and place it in the project root, which is the mechanism Claude Code provides for copying gitignored files into new worktrees.